**PyPI total size cap for `claude-agent-sdk`**

The `claude-agent-sdk` project, under which the Claude Agent SDK for Python is published, is capped by PyPI at a total size of 150 GiB. That cap was raised from 50 GiB in pypi/support#12262. The publish job of the release process guards against reaching it: if a release would take the project past 95% of the cap, the job refuses the release, and it does so before uploading anything.